The IT head of an architecture practice is reviewing where his staff's plugins come from. As Owner of the firm's Claude Team organization, he has to decide whether publicly listed plugins should remain a source, and he wants to know whether anyone checks them, including after an update.

Anthropic checks plugins that are listed in the directory, which is where plugins get a public listing. The checks are automated validation and a security scan on every version, so they aren't limited to a plugin's first submission. This matters to any Team or Enterprise organization that is deciding whether to keep the directory as a plugin source. Directory review is described with the submission pages, under "Prepare for review", and not with the plugin availability settings, so that is where the IT head reads how the checks work before he makes his decision.